`Did not re-enter your worktree <path>` means that, during an interactive resume, Claude Code refused the session's worktree binding as unsafe. The binding is the link between the session and its git worktree, a separate checkout with its own branch. Claude Code clears the binding, and the session continues without isolation. The message includes the specific refusal, which determines the fix: recreating the worktree for some refusals and changing the worktree path for others. If transcript writes are suppressed, it reports that the binding could not be cleared.